While building a dashboard for her company's Claude Code runners, an observability engineer named Hye-jin keeps meeting the word `pool` in metric series and an ID that starts with `ccpool_`. Her launch scripts never use that word, so she suspects a second resource that nobody told her about.

No second resource exists. In Claude Code self-hosted environments (public beta on Team and Enterprise plans), metric series and a few API fields still say `pool` for what is now called an environment. The `pool_id` field, whose value has the form `ccpool_...`, is the environment ID, so a `pool` identifier names the environment.

Command-line flags and environment variables use the spelling `environment`, as in `--environment-secret-file`. The `pool` spellings of those flags and variables are deprecated, but they still work.